Priya maintains hand-written code in the Anthropic SDK for TypeScript and keeps leaving the same remark on colleagues' pull requests. She wants it written down so that every reviewer catches the problem, and she needs to know where it goes.

The place is `REVIEW.md` in the anthropics/anthropic-sdk-typescript GitHub repository. That file holds code review instructions in two kinds of list: things to report as Important, alongside functional bugs, and things not to report. Most of the file is not hers to edit, because the generator writes it. The exception is the part headed "This repository's own rules", which holds the rules for reviewing the repository's hand-written code and has its own report and don't-report lists.

Priya adds her rule under that heading. If she wanted to reword a line anywhere else in `REVIEW.md`, that change would belong in the generator.